`cloud-recording.md` is an example file in the partner-built Zoom plugin, which lives in Anthropic's `knowledge-work-plugins` GitHub repository. Within the plugin, its path is `skills/video-sdk/windows/examples/cloud-recording.md`. The file contains C++ code for controlling cloud recording in Zoom Video SDK sessions on Windows. For an official reference, it names the `VSDK_CloudRecording` sample, which is found in Zoom's `videosdk-windows-rawdata-sample` repository on GitHub.